# Worked example: rewriting a Messages API request for Claude Haiku 5.5

This JSON request body was written for Claude Haiku 4.5 on the Claude API. It sets a thinking budget, sends a sampling parameter, and ends with a prefill, which is a final assistant turn for the model to continue.

```json
{
  "model": "claude-haiku-4-5",
  "max_tokens": 16000,
  "temperature": 0.2,
  "thinking": { "type": "enabled", "budget_tokens": 8000 },
  "messages": [
    { "role": "user", "content": "Summarize this bug report: ..." },
    { "role": "assistant", "content": "Summary:" }
  ]
}
```

Four edits prepare it for Claude Haiku 5.5.

1. The `model` value becomes `claude-haiku-5-5`. There is no dated version to look up, because this ID is fixed and has neither a date suffix nor a separate alias. A request that used `claude-haiku-4-5-20251001` gets the same replacement.
2. The `thinking` value changes to `{"type": "adaptive"}`. Claude Haiku 5.5 answers the `enabled` form with `budget_tokens` with a 400 error.
3. The `temperature` field comes out. So would `top_p` and `top_k`, had the request sent them.
4. The trailing assistant turn goes away so that `messages` ends with a user turn. Here the wish behind the prefill moves into the user's text.

```json
{
  "model": "claude-haiku-5-5",
  "max_tokens": 16000,
  "thinking": { "type": "adaptive" },
  "messages": [
    { "role": "user", "content": "Summarize this bug report. Begin with \"Summary:\". ..." }
  ]
}
```

The code that reads the response needs an edit too. If it treats the first content block as the answer, it should pick blocks by their `type` instead of their position.